`client.Beta.Files.List` in the C# SDK lists the files of one Claude Managed Agents session (beta) when `ScopeID` is set to the session's ID. `ScopeID` needs the `Betas` value `managed-agents-2026-04-01` in the same request. The result is iterated through `Paginate()`.

```csharp
var files = await client.Beta.Files.List(new() { ScopeID = session.ID, Betas = ["managed-agents-2026-04-01"] });
await foreach (var file in files.Paginate())
{
    Console.WriteLine($"{file.ID} {file.Filename}");
}
```